A freelance backend developer keeps his tools quiet on the network by habit, and in Claude Code he has turned off telemetry. He wonders whether that choice costs him the feature that lets Claude follow a log while a job runs, or whether he must switch telemetry back on to get it.

He can leave it off. According to Anthropic's changelog, Claude Code's Monitor tool and plugin monitors now work when telemetry is disabled, and also when nonessential traffic is disabled. Monitor runs a command in the background and feeds each output line back to Claude, which is how Claude watches logs and status as they change.

This holds for Claude Code 2.1.310 or later. If his installation is older than that release, updating it is the step he needs.